The `model` field on a Claude Managed Agents agent object names the Claude model that the agent uses. It accepts two forms. One is a bare string holding the model ID. The other is an object shaped `{id, speed?, effort?, inference_geo?}`, in which `id` carries the model ID and the three keys marked with a question mark are optional.

```json
{"name": "Analyst", "model": "claude-opus-5-6"}
```

```json
{"name": "Analyst", "model": {"id": "claude-opus-5-6", "effort": "high"}}
```